**The Opening Stages of an Enterprise Search Digest Run, in Order**

The digest skill in Anthropic's Enterprise Search plugin lays out eight numbered steps for Claude. The first three settle what period is covered, which tools are available and what is collected from them.

**Step 1: parse flags.** Claude works out the time window from the user's input. With `--weekly` the window is the last 7 days. With `--daily`, or with no flag at all, it is the last 24 hours. The third option, `--since <date>`, sets a custom range starting from a relative day or a date, as in `--since Monday`, `--since yesterday` or `--since 2025-01-20`.

**Step 2: check available sources.** Claude identifies the MCP sources, meaning the tools that the user has connected. If there are none, it is to tell the user that a digest needs at least one source and point them to their MCP settings to add chat, email, cloud storage or other tools.

**Step 3: gather activity.** Besides chat and email, four kinds of tool have instructions of their own:

- *Cloud storage* yields documents recently modified or shared with the user, plus new comments on docs that the user owns or collaborates on.
- *The project tracker* yields tasks assigned to the user, whether new or updated, followed tasks that others completed, and comments on tasks involving the user.
- *The CRM* yields changes in opportunity stage, new activities logged on the user's own accounts, and updated contacts or accounts.
- *The knowledge base* yields recently updated documents in relevant collections and new documents created in watched areas.

Steps 4 through 8 then identify key items, group them by topic, format the digest, handle unavailable sources and add summary stats.